**Why a rule in use can show no use in openshell-policy**

A network rule can carry real traffic and still appear unused in the evidence gathered by the openshell-policy reference in anthropics/claude-quickstarts. This happens when the rule has no `protocol: rest` and only a child process uses it, for example a helper started by `git`. NVIDIA OpenShell allows the child of a listed binary to connect, but it logs the connection with the child's path, which the rule does not list. The collector, `agentpolicy collect-audit`, discards that line because its binary check is stricter than enforcement. The mismatch errs on the side of less access.